**Q: I'm looking at the equity-research plugin in Anthropic's financial-services GitHub repo. How does the initiating-coverage skill break down its industry work when it researches a company?**

Industry work is Step 5, Industry Analysis, of Task 1 (Company Research) in the initiating-coverage skill. It has four parts, taken in order: define the industry, size the market, research growth drivers, and understand industry structure.

The first part, defining the industry, asks for three things. Claude records the industry classification (NAICS/SIC), sets out the industry's scope and boundaries, and identifies related or adjacent industries. Market sizing, growth drivers and structure follow as parts two through four.